A head of security at a fast-growing company must explain to the board why his staff cannot simply review more alerts each day. Jackie Bow, technical lead of Anthropic's Detection Platform Engineering team, has described the limit he is facing: "There's only so many alerts a human can look at in a day before they start to drop off in how detailed they're going into it." As Anthropic grows, its attack surface and the demands on its security team grow too, and Bow said of her team, "We can't scale to meet the needs of Anthropic without augmenting with something like Claude." Her team responded by building its own Claude-powered platform, CLUE. Bow called the present "the golden age of the security engineer," and her reason was that she can finally build the tools she always wished she had.